How many workspaces Access Transparency reaches depends on how it was turned on. When Anthropic enables this Claude Platform feature for an organization, all of the organization's workspaces are covered. It can also be on for only some workspaces. In that case the record of Anthropic personnel viewing covered content exists for those workspaces alone, and the others get no records.